**From Permission Prompts to Sandboxing in Claude Code**

Claude Code is Anthropic's coding tool in which Claude writes, tests and debugs code alongside a developer. To do that work it navigates the codebase, edits multiple files and runs commands. Anthropic acknowledges that this breadth of access can introduce risks, especially in the case of prompt injection, and gives the example of Claude deleting files that the user never intended to delete.

As Anthropic described it on October 8, 2025, Claude Code's existing protection was a permission-based model. The tool was read-only by default and asked before making modifications or running any command. One exception applied: static analysis auto-allowed safe commands such as `echo` or `cat`. Most operations, however, still needed the user's explicit approval.

Anthropic saw two costs in this design. Clicking "approve" over and over slows development down, and it can lead to "approval fatigue", a state in which users might not pay close attention to what they are approving. The alternative Anthropic chose is sandboxing, which creates pre-defined boundaries inside which Claude can work more freely instead of requesting permission for each action.

The shift was announced in the article "Beyond permission prompts: making Claude Code more secure and autonomous", dated October 8, 2025. It introduced two features built on top of sandboxing: a sandboxed bash tool, and Claude Code on the web. Anthropic designed both with the same pair of aims, namely a more secure place for developers to work and more autonomous operation by Claude with fewer permission prompts.